During an outage at his company's API proxy, Tomás watched the logs and wondered how many requests a single stuck Claude Code call could fire before giving up. He maintains the proxy and wants a number for his capacity notes.

Claude Code 2.1.286, released on September 30, 2026, gave him a ceiling. That release changed how failed API requests are retried so that a single limit applies to the whole model call. With the default retry settings, one failing call sends no more than 14 requests.

The figure of 14 holds only for the default settings, so Tomás should check whether his team has altered its retry configuration before writing it down. He can also run `claude --version` on developers' machines to see whether they have 2.1.286, the version that introduced this behavior.